Closed, half open, and open are the three poses of an iPhone Duo, and a developer who wants to see an app in each one can do it without leaving Claude Code Desktop. The feature for this is the iOS Simulator pane, a public beta on macOS that shows the simulated device live beside the conversation with Claude and lets the iPhone Duo simulator be folded into any of those poses. It works with simulated devices rather than physical hardware, and the iPhone Duo requires at least Xcode 27.1 and Claude Desktop v4.29.0.